Claude Code opened without complaint on Tunde's laptop, so he assumed his Microsoft Foundry setup was fine. He is a data analyst, and when he asked his first question about a sales script, an error came back where the answer should have been:

```text
API Error: ANTHROPIC_FOUNDRY_RESOURCE must be a Foundry resource name
```

The quiet launch proved nothing, because Claude Code doesn't report this problem as a startup warning. It shows the message in place of Claude's reply, having refused the value before sending any request. The cause is a URL or host name in the `ANTHROPIC_FOUNDRY_RESOURCE` environment variable, which accepts only a bare resource name.

Tunde had pasted `https://my-resource.services.ai.azure.com/anthropic`. He fixes it in two steps: set the variable to the resource name alone, `my-resource`, and then restart Claude Code.